**Q: If I understand it, adding my own auto mode rules in Claude Code replaces the built-in list unless I include a special marker. Have I got that right?**

A: Yes. The marker is the string `"$defaults"`, supported since Claude Code 2.1.118. Include it in `autoMode.allow`, `autoMode.soft_deny`, or `autoMode.environment`, and your custom rules are added alongside the built-in list instead of replacing it. It works in any of those three settings, so put `"$defaults"` in whichever one you are customizing when you want to keep the built-in entries and extend them with your own.